An infrastructure lead wants to know where Claude's sessions run for each Slack channel, and which channels use the team's own self-hosted runners.

The `environment_id` setting answers this. The `anthropic_beta_claude_tag_slack_channels` data source of the Anthropic Terraform provider returns it as a read-only String under `items.settings` for every Claude Tag channel. The prefix tells the two kinds apart: a value starting with `env_` is the environment Claude's sessions run in, and a value starting with `ccpool_` is the identifier of a self-hosted runner pool.

```hcl
data "anthropic_beta_claude_tag_slack_channels" "all" {
  slack_workspace_id = "T0123ABCD"
  include_inherited  = true
}

output "environments" {
  value = [for c in data.anthropic_beta_claude_tag_slack_channels.all.items : c.settings.environment_id]
}
```

The nearest settings level that sets `environment_id` decides, so `include_inherited = true` shows the value that applies rather than only what a channel stores.